**Listing RBAC Roles from Terraform**

A Terraform configuration that needs a list of RBAC (role-based access control) Roles can get it from Anthropic's provider, published at the address `anthropics/anthropic` and currently in public beta as pre-release software. The roles arrive in a read-only attribute list called `items`, so the configuration reads these values and does not set them. The data source that supplies this list is named `anthropic_beta_rbac_roles`.